**For a single experiment I'd like my Managed Agents agent to work without web search. I assume that means creating a second agent?**

A second agent isn't needed. Claude Managed Agents lets one session deviate from its agent's definition through the `agent_with_overrides` form of the `agent` field. It takes the agent's `id`, an optional `version`, and any of `model`, `system`, `tools`, `mcp_servers` or `skills`. In TypeScript:

```ts
const session = await client.beta.sessions.create({
  agent: {
    type: "agent_with_overrides",
    id: agent.id,
    tools: [{
      type: "agent_toolset_20260401",
      default_config: { permission_policy: { type: "auto" } },
      configs: [{ name: "web_search", enabled: false }],
    }],
  },
  environment_id: environmentId,
});
```

The overrides apply to this session only. Other sessions that reference the agent by ID still get the configuration stored on the agent.